**I looked for `country` at the top level of a Claude API user profile response and it wasn't there. Where is it?**

It sits one level down, in the `external_user_details` object. In the example response of Get User Profile (`GET /v1/user_profiles/{user_profile_id}`, in the beta part of the Claude API reference), that object has seven keys:

```json
"external_user_details": {
  "account_status": "active",
  "country": "US",
  "email_hash": null,
  "entity_type": "business",
  "name_hash": null,
  "onboarded_at": "2024-11-02T08:15:00Z",
  "reference_id": "user_12345"
}
```

Here `country` is `"US"`, `account_status` is `"active"`, `entity_type` is `"business"` and `reference_id` is `"user_12345"`. The `onboarded_at` key holds a timestamp. Both `email_hash` and `name_hash` are null in this example, so code that reads them should handle null.